A marketing lead at a gym chain has heard a few members say that they would prefer to book classes by phone app. Her director wants numbers: how many members feel this way, and how strongly?

Surveys answer that kind of question. In Anthropic's knowledge-work-plugins repository, the Design plugin's user-research skill lists surveys as best for quantifying attitudes and preferences, which means putting numbers on what people think and like. The skill sets the sample size at 100+ and the time at 1-2 weeks.

She should therefore plan for a sample of at least 100 members and reserve one to two weeks. That is far more people than the 5-8 the skill gives for user interviews, a method that it recommends for deep understanding of needs and motivations. To get help from the skill, she can ask about "survey design", one of its trigger phrases.